**Q: I hit Ctrl+Enter in Claude Code to send a message while a tool was still running, and my hook that runs after tool calls got cut off partway. What happened?**

Your `PostToolUse` hook, which runs after a tool completes, was working against a short deadline. If pressing `Ctrl+Enter` ends the turn while a tool is running and the tool then finishes, Claude Code runs your `PostToolUse` hooks on the result but gives them only 10 seconds. This is the behavior from v2.1.319 onward.

In some cases the hooks don't even get that long, because for these hooks `Ctrl+Enter` acts as `Esc`, which cancels them at once. That happens, for example, when you queued a `!` command ahead of your messages, or when background tasks are disabled, such as with `CLAUDE_CODE_DISABLE_BACKGROUND_TASKS`.